End-of-game scoring in a board game companion app involves bonuses that depend on other bonuses. A wrong winner ruins the evening, so the maker cares more about correctness than token use. The app calls Claude Sonnet 5.5 with structured outputs, meaning the response text is JSON that matches a schema.

The maker should use adaptive thinking and set effort, the control for how much the model thinks, to `xhigh`. On JSON tasks that need a few steps of working out, `xhigh` gives Claude Sonnet 5.5 its highest accuracy. It does so even without the system prompt line `Think the problem through before you answer.`

The cost is more output tokens than at `high`. If that becomes a concern, `high` effort with that line at the end of the system prompt comes close to `xhigh` accuracy. The `between_tools` thinking type is not accepted at `xhigh` and returns a 400 error.